**Prompts before edits and comment replies on an artifact**

If Claude Code stops for approval ahead of every reply to a comment on an artifact (a live web page on claude.ai), and at least one time in each conversation before it modifies the page, that is a defined rule. It holds outside `bypassPermissions` mode, and auto mode sends these cases to the classifier for review. The condition that triggers both checks is that you shared the artifact publicly.